**A key per department on Claude Enterprise?**

Marketing, logistics and support all use Claude Enterprise at an outdoor-gear retailer. The developer who automates the company's cloud setup has drafted a script that creates three encryption keys, one per department, mirroring how she organizes other cloud resources.

Customer-managed encryption keys (CMEK) let the retailer's own key wrap the data keys that encrypt its stored data at Anthropic, but the scope doesn't match her script. On Claude Enterprise, a key protects the whole organization, and the organization can have only one key. The script should create a single key, which covers all three departments.

She may be remembering a different product. On Claude Platform, Claude Platform on AWS, and Claude Models on Google Cloud (Anthropic managed), a key protects a workspace. On Claude Enterprise the unit is the organization.